**Q: New to this. I'm reading the Claude Cookbook guide "Classification with Claude" and reached the Python function `simple_classify`. What am I supposed to learn from it?**

That function sorts an insurance support ticket into one of 10 categories with `claude-haiku-5-5`, and it demonstrates three prompt engineering techniques:

1. **A structured prompt template.** The category definitions and the ticket are supplied in XML so Claude can parse them easily.
2. **Output controlled with tags and a stop sequence.** The prompt asks for the label between `<category>` tags, and `stop_sequences=["</category>"]` makes Claude stop right after the label.
3. **Default sampling.** Current Claude models, including Claude Haiku 5.5, do not accept `temperature`, `top_p`, or `top_k`, so the function sets none of them. The constrained output format keeps predictions consistent.